A law office's receptionist wants the buttons on her desk phone rearranged, so Yusuf, a freelance developer, is writing a small Zoom Phone tool that reads a device's line keys and reorders them. He expects every permission string to end in a suffix.

These two can also go without one. The Zoom plugin's granular scopes reference in the anthropics/knowledge-work-plugins repository maps endpoints to OAuth scopes, the permission strings an app requests. According to it, both Device Line Keys endpoints list an unsuffixed scope alongside the `:admin` and `:master` variants:

```
phone:read:device_line_keys
phone:read:device_line_keys:admin
phone:read:device_line_keys:master
phone:update:device_line_keys
phone:update:device_line_keys:admin
phone:update:device_line_keys:master
```

The three read forms belong to "Get device line keys information". The three update forms belong to "Batch update device line key position". Yusuf's tool needs a read form for the first call and an update form for the second.